Switching to another `model` in the middle of a message thread (beta) on the Claude Messages API requires a new thread, and so does a different `tool_choice` or `thinking` setting. The application sends a fresh create request that carries the whole conversation and the new value. Attempting the change on a continue request fails, because these settings are fixed for all requests of one thread. The failure is a 400 that lists the changed fields, and it is identified as `thread_fingerprint_mismatch`.